A veterinary clinic's scheduling software exports appointment history as a spreadsheet, and the developer wants a Claude agent to look for no-show patterns. Her first attempt pasted thousands of rows into the opening message, which was awkward to build and hard to read.

For Claude Managed Agents in the Python SDK, a cleaner start is to upload the data as a file. Open it in binary mode (`"rb"`) and hand the open file object to `client.beta.files.upload` through the `file` argument. The call lives in the SDK's `beta` namespace.

```python
import anthropic

client = anthropic.Anthropic()

with open("data.csv", "rb") as f:
    file = client.beta.files.upload(
        file=f,
    )

print(file.id)
```

The returned object carries `file.id`, which identifies the upload. She keeps that value, because it is what goes into the `file_id` field of a `resources` entry when she later creates the session that should see the data.